**Q: I'm new to this plugin. Why does privacy-legal want to read our public privacy policy during setup, and what is it looking for in there?**

It is looking for promises. The cold-start-interview skill in Anthropic's privacy-legal plugin (claude-for-legal repository) instructs Claude to extract every commitment from your policy: the data categories collected, the purposes, retention, third parties and user rights.

The skill treats those commitments as promises that the PIA skill, which drafts privacy impact assessments (PIAs), needs to check against. Its reasoning is that every PIA and every data processing agreement (DPA) has to be consistent with the policy. The public privacy policy is one of three seed documents requested in Part 4 of the interview.